With an API key stored in `ANTHROPIC_API_KEY`, a shell command is enough to fetch a workspace's dreams from the Claude API. The key goes in an `Authorization: Bearer` header, alongside `anthropic-version: 2026-10-21` and `anthropic-beta: dreaming-2026-04-21`. The command below calls the beta List Dreams endpoint with no query parameters.

```bash
curl https://api.anthropic.com/v1/dreams -H 'anthropic-version: 2026-10-21' -H 'anthropic-beta: dreaming-2026-04-21' -H "Authorization: Bearer $ANTHROPIC_API_KEY"
```